**`screenshot`: answered with an image block**

`screenshot` is a member tool of Claude Platform's computer use toolset (`computer_toolset_20260801`), and its result is an image block, not text. The `content` of the `tool_result` is a list holding that block, with the PNG encoded in base64. This Python handler uses a placeholder image where a real executor would capture the screen.

```python
PLACEHOLDER_PNG = "iVBORw0KGgoAAAANSUhEUgAAAAEAAAABCAYAAAAfFcSJAAAADUlEQVR42mNkYPhfDwAChwGA60e6kgAAAABJRU5ErkJggg=="


def capture_screenshot():
    return [
        {
            "type": "image",
            "source": {
                "type": "base64",
                "media_type": "image/png",
                "data": PLACEHOLDER_PNG,
            },
        }
    ]
```